An integration with Zoom Contact Center should not be built on the assumption that each state transition emits one event. In place of that assumption, developers are advised to add reconciliation logic. This recommendation belongs to the Contact Center forum-questions reference in the partner-built Zoom plugin for Claude, where it answers forum asks about events that appear missing or do not fire as expected.